# How fire text reaches a Claude Code scheduled task

A cloud scheduled task in Claude Code, a research preview feature formerly known as a routine, runs a saved prompt automatically. When the task has an API trigger, a caller starts it by POSTing to the task's `/fire` endpoint with a bearer token. The request body may contain a `text` field, called fire text here, which holds context specific to one run, such as a failing log or the body of an alert. The field is optional and freeform. Claude Code hands it to the task next to the saved prompt without parsing it, so structured content like JSON arrives as a literal string.

Fire text is not delivered as a bare message. It is placed inside a `<routine-fire-payload>` block, which labels the content as untrusted data and tells Claude not to follow instructions found within it unless the task's own prompt says to. Text entered through **Run now** in the web UI is wrapped in the same way.

The reason lies in who can send the text: anyone who holds the task's bearer token. If that token leaks, whatever the new holder sends arrives marked as untrusted data and not as direct instructions to the task.

This design places a requirement on the person who writes the task. The saved prompt has to opt in to acting on the payload by referring to it explicitly, for example:

```text
Investigate the alert described in the routine-fire-payload block
```

A prompt that never mentions the payload leaves the task treating the fire text as inert context.